**Q: Our draft Claude Code sandbox policy has a pile of keys set to `false`, like `allowAppleEvents` and `filesystem.disabled`. Do those switch off parts of the sandbox?**

It's the opposite. Each of these keys is a setting that loosens Bash sandboxing, and setting it to `false` in a managed policy keeps that loosening turned off. All eight sit under `sandbox`, with three nested one level deeper under `filesystem` or `network`:

```json
{
  "sandbox": {
    "enableWeakerNestedSandbox": false,
    "enableWeakerNetworkIsolation": false,
    "allowAppleEvents": false,
    "allowNestedUserNamespaces": false,
    "allowNewRepositories": false,
    "filesystem": { "disabled": false },
    "network": {
      "allowAllUnixSockets": false,
      "allowLocalBinding": false
    }
  }
}
```

Turning Bash sandboxing on is the job of a separate key, `sandbox.enabled`, which your policy sets to `true`.